**Q: I keep seeing "with the HIPAA configuration applied" next to Claude Code and Cowork. Is that just the HIPAA switch in our Claude Enterprise settings?**

No, these are two separate steps. Enabling HIPAA happens when the Primary Owner activates HIPAA compliance in organization settings under "Data and privacy" and accepts Anthropic's Business Associate Agreement (BAA). "The HIPAA configuration" is something further: a configuration that the Primary Owner applies to Claude Code (local mode) and Cowork (local mode). Finishing the first step does not complete the second. The difference matters for coverage, because Cowork in Claude Desktop is eligible under the BAA only once that configuration has been applied.